**Troubleshooting the advisor tool on the Claude API**

The advisor tool (beta, header `advisor-tool-2026-03-01`) lets an executor model, the one answering the request, consult a higher-intelligence advisor model while generating. Several surprises in its output are expected behavior.

**The advice is unreadable.** Advice appears in an `advisor_tool_result` block within the response's `content`. When the advisor is `claude-opus-5-6`, the advice is encrypted, so the executor can use it while the application cannot read it. Setting the advisor tool's `model` to `claude-opus-4-8` gives advice that the application can read.

**The call has no arguments.** A `server_tool_use` block named `advisor` with an empty `input` is correct. The executor chooses the moment of the call, and the server assembles the context for the advisor.

**The advisor seems unaware of the executor's plan.** Check where the plan was written. The advisor's transcript includes your system prompt, the tool definitions, earlier turns and tool results, and the text that the executor has written so far in the current turn. The executor's thinking blocks are not something to rely on, and a plan that exists only in thinking might never reach the advisor.

**The advisor never calls your tools.** It reads your tool definitions as part of the transcript, but it runs without tools and without context management, under a system prompt that Anthropic supplies.

**The advisor's reasoning is missing.** Only the advice text is passed to the executor. The advisor's thinking is not included in what the executor receives.